A startup founder wants to try an AI mail client against an old Gmail account that he has always protected with just a password. He knows that he needs a special app-specific login for it and heads straight off to create one, but there is an earlier step that he has skipped.

Anthropic's Email Agent Demo, a local-only sample powered by Claude and the Claude Code SDK, connects to Gmail with an App Password, a 16-character password used in place of the regular one. App Passwords require 2-Factor Authentication, so that has to be switched on first:

1. Go to the Google Account Security page at myaccount.google.com/security.
2. Click "2-Step Verification" and follow the setup.

After 2-Factor Authentication is enabled, he can generate the App Password at myaccount.google.com/apppasswords and enter it in the demo's `.env` file.